A project created from the working folder is the recommended setup for anyone who runs competitive teardowns regularly in Claude Cowork. The working folder is the local folder holding competitor screenshots, help-center PDFs, the team's own screens and the heuristic rubric, which Claude accesses through the Claude desktop app. Turning it into a project keeps the rubric and memory attached.